**Q: I'm just getting started with Anthropic's Terraform provider and noticed a resource called `anthropic_beta_bedrock_memory_store`. What does it actually manage?**

It manages a `memory_store` on Amazon Bedrock. A memory store is a named container for agent memories, and you make one available to an agent by attaching it to a session via `resources[]`.

The resource belongs to the Anthropic Terraform provider, whose only official source address is `anthropics/anthropic`. That provider manages an Anthropic organization and its Claude Managed Agents resources as code. It is in public beta, and Anthropic warns that continued development may bring breaking changes that require updates to your configuration.